Scopes for a Linked billing OAuth app (Claude Platform, beta) are managed on its **Permissions** tab in the Claude Console, and one of them can't be restored after you take it away. It can exist on apps that predate the current scope, `billing:attribution`, and a customer who approved nothing else gets no token of their own. The scope with this one-way removal is the deprecated `org:billing_attribution`.